An event-ticketing company's refund assistant is deployed in four environments, and a new hire assumes that each needs its own name for Claude Opus 4.5. Two strings cover all four.

The dated model ID, ending in `20251101`, works on the Claude API and on Claude Models on Google Cloud (Anthropic managed). The undated form is the ID on Microsoft Foundry and Claude Platform on AWS, and on the Claude API it serves as an alias, a second name for the model.

| Environment | Value to send |
| :-- | :-- |
| Claude API | `claude-opus-4-5-20251101` (alias `claude-opus-4-5`) |
| Claude Models on Google Cloud (Anthropic managed) | `claude-opus-4-5-20251101` |
| Microsoft Foundry | `claude-opus-4-5` |
| Claude Platform on AWS | `claude-opus-4-5` |

Amazon Bedrock and the Google managed offering use other formats. Claude Opus 4.5 is deprecated and retires on January 22, 2027, with Claude Opus 5.6 as its recommended replacement.